# Session IDs in the Claude Agent SDK

The Claude Agent SDK records each agent run as a session, a history of prompts, tool calls, tool results and responses. Each session has an ID, a string such as `5b3f2c1a-8d4e-4f6b-9a7c-2e1d0f9b8a6c`. Two operations depend on it: resume, which adds to one specific session, and fork, which starts a new session from a copy of another's history.

## Where the ID appears

The usual place to read it is the `session_id` field of the result message. Python calls this type `ResultMessage` and TypeScript calls it `SDKResultMessage`. Successful results and error results both include the field.

An application that wants the ID sooner can take it from the init `SystemMessage`, which arrives before the result. The location differs by language. TypeScript exposes the ID directly on the message, whereas Python places it inside `SystemMessage.data`.

## How the ID is used

The ID goes into the `resume` option of a new `query()` call. In Python:

```python
options = ClaudeAgentOptions(
    resume=session_id,
    allowed_tools=["Read", "Edit", "Write", "Glob", "Grep"],
)
```

The TypeScript form is `options: { resume: sessionId, allowedTools: [...] }`. Either way the agent has the whole prior context available and proceeds from the session's last point.

## Why applications resume

Three situations are common. In the first, a task has completed and the user wants action on it: an agent that already analyzed the code can take the prompt "Now implement the refactoring you suggested" without reading the files again. In the second, a run stopped at a limit and needs to go further. In the third, the process restarted, and an ID captured before shutdown restores the conversation.